# Postmortem: a cached support chat that compacted too late

**Background.** The chat service runs `claude-opus-5-6` on the Claude API with prompt caching and on-demand compaction (beta header `compact-2026-09-04`). In that feature the application chooses when to ask Claude for a summary, and it may do so after any completed turn. The team set its trigger at 120,000 tokens.

**What went wrong.** The trigger added `input_tokens` and `output_tokens` from the last response's `usage`. That sum estimates the next request when nothing is cached, but with prompt caching `input_tokens` counts only what follows the last cache breakpoint. One response showed the gap:

| Field | Tokens |
| --- | --- |
| `input_tokens` | 900 |
| `output_tokens` | 1,000 |
| `cache_read_input_tokens` | 140,000 |
| `cache_creation_input_tokens` | 3,100 |

The trigger saw 1,900 while the real figure was 145,000, so the conversation kept growing.

A manual compaction much later returned HTTP 200 with empty `content`. The handler read the first block without checking `stop_reason` and crashed. The stop reason, which is the one the summarization call ended with, was `"model_context_window_exceeded"`: no room remained for the summarization prompt.

**Cost.** Calls that produce no summary are still billed and are listed in `usage.iterations`, with zero usage when no call could be made.

**Changes made.**

1. The estimate now sums all four fields and compares the result with a limit below the model's context window. The token counting endpoint, given the same messages, serves as a cross-check.
2. The handler reads `stop_reason` before looking for the `compaction` block, and the chat continues on its existing history when none arrives.
3. Resends change something: fewer messages or shorter `instructions` after `"model_context_window_exceeded"`, a larger `max_tokens` after `"max_tokens"`, and `instructions` that forbid tool calls after `"tool_use"`.